**How to turn on cache diagnostics in the Claude Messages API**

Cache diagnostics on the Claude API is opt-in per request. Since September 23, 2026, it is out of beta, so the `cache-diagnosis-2026-04-07` beta header is no longer needed. Code that still sends the header keeps working as it did before.

1. Add a `diagnostics` object to the body of your `POST /v1/messages` request. This object is what opts the request in.
2. On the first turn of a conversation, set `previous_message_id` to `null`. The relevant part of the body looks like this:

```json
{
  "diagnostics": { "previous_message_id": null }
}
```

3. Keep sending `diagnostics` on each later turn, with `previous_message_id` pointing at the earlier message.

Step 3 matters because of how the API stores fingerprints. A request's fingerprint is the stored record that a later turn refers back to, and since September 9, 2026, the API saves it only for requests that carry the `diagnostics` object. If you skip the object on one turn and send only the beta header, the request is accepted but nothing is saved. A later turn that names it in `previous_message_id` then reports `previous_message_not_found`.

On the response side, expect the `diagnostics` field every time. Since September 23, 2026, all responses from `POST /v1/messages` contain it, and its value is `null` when the request had no `diagnostics` object. Test for `null` in your parsing code, because checking whether the key exists no longer tells you whether the request opted in. Requests that sent the beta header got this behavior a few days earlier, on September 18, 2026; before that date, the field was left out of their responses when the object was missing.